**Q: We turned on the chart's egress policy for our Claude Enterprise MCP tunnel, and outbound traffic goes through a forward proxy on port 3128. Does the `anthropic` key change?**

Yes. With the Helm chart's egress policy enabled and a forward proxy in the path, `anthropic` takes the forward proxy's port and IP ranges:

```yaml
networkPolicy:
  egress:
    enabled: true
    anthropic: {port: 3128, cidrs: [10.20.0.15/32]}
```

Substitute your forward proxy's ranges for `10.20.0.15/32`. You also list your own MCP servers under `mcpServers` in the same `egress` block, including those in the release's namespace.

All of this depends on using the egress policy. A forward proxy setup without that policy leaves `networkPolicy` out of `values.yaml`.